**Q: Authless hosted MCP server. How do I tell users apart?**

You don't get a per-user identity in that setup. The abuse-protection reference in the `build-mcp-app` skill, part of Anthropic's `mcp-server-dev` plugin, gives two reasons. Authless mode has no token, so requests carry no credential tied to a person, and the stateless transport gives no session ID either. IP addresses help only partly: hosts such as Claude Desktop and Claude Code connect directly from the user's machine and have distinct IPs, but claude.ai web users all arrive through Anthropic's shared egress ranges. The reference says that if true per-user limits matter, that is the trigger to add OAuth.